Financial advisors, enterprise RIA firms and broker-dealers are the intended users of one CRM connector in the Claude marketplace, provided they already manage their client relationships in that CRM. For a broker-dealer or advisor in that position, the tool that puts their customer relationship management data inside Claude is the Wealthbox connector, named after the Wealthbox CRM it draws from.